**An invalid tree counts as a failed hook in Claude Code**

A Claude Code mod hook can fail without throwing an error or timing out: returning a result of the wrong shape is enough. One case in that category is a `ui.render` hook whose tree fails validation. Claude Code treats it like any other failed hook. With no `.catch` handler attached, it is skipped if it hadn't called `next`, the function that passes the event on, and a result from a `next` that already resolved stands.